`GetRawdataVideoSourceHelper()` returns the `IZoomSDKVideoSourceHelper` used to register a virtual camera in the Zoom Windows Meeting SDK. The code calls `setExternalVideoSource` on that helper with its video source object and then joins with `meetingService->Join(joinParam)`. In the Zoom plugin's example, the custom video then serves as the meeting "camera".

```cpp
IZoomSDKVideoSourceHelper* videoSourceHelper = GetRawdataVideoSourceHelper();
videoSourceHelper->setExternalVideoSource(videoSource);
meetingService->Join(joinParam);
```